**"Claude gets its own browser in Cowork"**

"Claude gets its own browser in Cowork" is an entry in Anthropic's changelog on claude.com. It announced that Cowork has a built-in browser. According to the entry, this browser lets Claude check pages and fill forms, and more generally handle the web part of a task, without borrowing the user's Chrome browser. The entry lists its product as Claude and its surface as Desktop.